The owner of a pet supply store is reviewing a proposed block list from his hosting contractor. One line would reject requests identified as `Claude-Agent`. Before he approves it, he asks who would actually be affected.

His own customers would be. `Claude-Agent` identifies agentic browser use, where some Claude products, including Claude Duet, use a browser hosted by Anthropic to complete tasks at a user's direction. Allowing or disallowing this traffic controls whether a site's users can ask Claude services that rely on this type of browser to complete tasks on that site. If he allows it, shoppers can hand such tasks to Claude; if he disallows it, they can't.

Either way, the rule should match on the `Claude-Agent` token and verify the source IP against the addresses listed under Claude-Agent at https://claude.com/.well-known/sail, as the header can be sent by anyone.